A change to an organization's frontier services data use setting can be read from the Claude Compliance API by listing activities with `GET /v1/compliance/activities`. What the setting was and what it became are given in `previous_value` and `current_value`, where each may be true, false, null or absent. The change is not a top-level field of the activity: it is one of the `updates` inside a `ClaudeOrganizationSettingsUpdated` activity, marked with the `type` `"frontier_services_data_use_enabled"`.